Hannah handles identity tooling at a retail chain that uses Claude Enterprise. Her automation was set up with only the `write:members` scope, and now she has been asked to switch a batch of store managers to the `managed` role. Before running it, she checks whether her setup is enough.

It isn't yet. The Claude API's beta Update User endpoint, `POST /v1/organizations/users/{user_id}`, accepts two roles for Claude Enterprise organizations: `user` and `managed`. Changing a User's role to `managed` requires the `write:rbac_groups` scope in addition to `write:members`, so Hannah needs both scopes before sending:

```json
{"role": "managed"}
```

Roles such as `developer`, `billing` and `claude_code_user` are the ones that Console and API organizations accept, so her Claude Enterprise automation should offer only `user` and `managed`.